Writing down the user's approval answer before sending it protects a Claude Managed Agents client (beta sessions API) from scripts that approve themselves. The safeguard is for deployments where a script unavoidably has access to an API key, a Claude API access token or a self-hosted worker's cloud credentials. With any of these it can send a `user.tool_confirmation`, and the TypeScript reference custom tool loop takes the first processed one as final. The client therefore checks its stored answer before executing a call that needed approval, meaning one with `evaluated_permission` of `"ask"`.